A property maintenance app keeps a lookup table from each pending request to the helper agent that made it, so that replies can be addressed correctly. The plumbing agent asks to run a command, while the scheduling agent asks the app for a contractor's free slots.

That table is unnecessary in Claude Managed Agents (beta, header `managed-agents-2026-04-01`), because the server routes each response to the correct session thread automatically. The client chooses the event type that fits the request. A permission request takes `user.tool_confirmation`, identified by `tool_use_id`. The output of a custom tool, such as the free-slots lookup, goes back as `user.custom_tool_result`, identified by `custom_tool_use_id`.

An approval in Python, where `event_id` is the ID of the call being answered, names the session and the call but no thread:

```python
client.beta.sessions.events.send(
    session.id,
    events=[
        {
            "type": "user.tool_confirmation",
            "tool_use_id": event_id,
            "result": "allow",
        }
    ],
)
```